Two days before shipping, a release engineer at a tutoring company notices that his team's video-call code uses method names copied from notes written some time ago. He wonders whether those names can still be trusted.

The Meeting SDK Web 5-Minute Preflight Runbook, part of the partner-built Zoom plugin for Claude, addresses this with a warning: "SDK/API names can drift by version; validate current names against docs/raw-docs before release." A name that was right for one version of Zoom's Meeting SDK may differ in another, so the check belongs before release.

The runbook lists places to check. The official docs include https://developers.zoom.us/docs/meeting-sdk/web/ and https://marketplacefront.zoom.us/sdk/meeting/web/index.html. The raw docs in the repo include `raw-docs/developers.zoom.us/docs/meeting-sdk/web/`. The engineer compares each SDK and API name in his code with the current ones there.